**The last screen and full report after adding Claude Science work**

The last screen shown after adding Claude Science app work to Claude lists any skipped skills, Specialists or large files, and it offers a full report to download. On Pro, Max and Ultra it also has an **Add** button for some custom connectors, which saves typing them in again. On Team and Enterprise, allowed websites don't come over automatically. Copy your list, or find it in the full report, and ask your admin to add the sites.